The 2026 FTI Consulting / Relativity General Counsel Report measured how many general counsel reported generative AI use within their teams. It found that 87% did, up from 44% the prior year and 20% in 2023. Anthropic cited the report at the opening of "Deploying Claude across the legal industry," its May 15, 2026 article on how legal professionals use Claude.